A team migrating 500 files, a developer sweeping an entire codebase for bugs, a researcher who needs sources checked against one another, and an engineer who wants a difficult plan drafted from several independent angles before picking one can all use the same Claude Code feature. It is the dynamic workflow, a JavaScript script that Claude writes to coordinate many subagents in the background. Paid plans, Anthropic API access, Amazon Bedrock, Google Cloud's Agent Platform and Microsoft Foundry support it, with Pro needing it turned on in `/config`.